Ruth has tried several fixes for a bank that won't load in Claude and wants to ask for assistance. To save time, she drafts a message containing her online banking username, password, and full account number.

She should take those details out. For Personal Finance, Claude's beta for linked financial accounts on Pro, Max, and Ultra plans in the US, a bank login or full account number should never be shared with anyone, and that includes Support. Signing in to a bank happens through Plaid, the network that connects apps to banks, so Claude doesn't ask for or see her bank password.

To reach help on the web, Ruth clicks her initials or name in the lower left corner of Claude and then clicks "Get help."